**Typical order versus guaranteed order: the advisor consultation as a case**

Event-driven clients often fail by treating the sequence they usually observe as a promise. The advisor in Claude Managed Agents (beta) illustrates the difference. An advisor, configured as the `advisor` member of an agent's `multiagent` block, is a model that the session's primary thread consults during a turn when it needs to plan an approach, get unstuck or have work reviewed before finishing.

Every consultation gets a thread of its own, spawned by the platform under the name `anthropic.advisor`, which terminates itself afterward. The usual sequence is `session.thread_created`, `session.thread_status_running`, `agent.thread_message_received` with the advice, `session.thread_status_idle` with `stop_reason: end_turn`, and finally `session.thread_status_terminated`.

The third event is not guaranteed to come before the fourth and fifth. A client therefore has to track two independent questions: whether the thread has ended, and whether the advice has arrived. This plain Python helper, which takes an event's type and its payload as a dictionary, keeps them apart:

```python
ADVISOR = "anthropic.advisor"

def track(state, event_type, payload):
    if event_type == "agent.thread_message_received":
        if payload.get("from_agent_name") == ADVISOR:
            state["advice_delivered"] = True
    elif event_type == "session.thread_status_terminated":
        if payload.get("agent_name") == ADVISOR:
            state["thread_ended"] = True
```

The two branches read different fields because the reserved name travels in `from_agent_name` on the delivery and in `agent_name` on lifecycle events. Neither branch sets the other's flag, so the result is correct in either order.

The helper ignores `agent.tool_use` and `agent.thread_message_sent`. A consultation produces neither, so the first sign that one has begun is typically the creation of the advisor's thread.